A podcast show-notes generator has Claude read the articles that hosts mention. To cut token use, a developer opens a pull request that changes one string in the Messages API request, from `web_fetch_20250910` to `web_fetch_20260209`. The reviewer asks whether anything besides token count changes.

Data retention eligibility does. These strings name versions of the web fetch tool, with which Claude retrieves webpages and PDFs. Version `web_fetch_20260209` and the later ones (`web_fetch_20260309` and `web_fetch_20260318`) use dynamic filtering: Claude writes and runs code to filter fetched content before it enters the context window. Because of that, they are not eligible by default for two zero data retention (ZDR) arrangements, Legacy ZDR and EFS ZDR.

The pull request description should state this. Setting `"allowed_callers": ["direct"]` on the tool turns dynamic filtering off, though that gives up the filtering that motivated the change.